**Comparing the Routing, Hooks and Local Components of the Salesforce Development Plugin**

The Salesforce Development plugin for Claude Code states an order of preference twice in its marketplace listing, once for the plugin as a whole and once for its primary agent, `salesforce-dev`.

| Step | Plugin capability tiers | `salesforce-dev` routing |
|---|---|---|
| First | Skills | Skills |
| Second | Salesforce CLI | SF CLI |
| Third | Salesforce MCP | Direct API, as a last resort |

Both orders begin with skills and move next to Salesforce's command-line tool. They differ in the final step: the plugin's tiers end at Salesforce MCP, while the agent's routing ends at the direct API. The agent needs no manual start, since it activates automatically in Salesforce projects where `sfdx-project.json` is present.

**Hooks.** A hook runs when a particular event occurs. The plugin includes hooks for six events, which sort into three groups:

- Around tool calls, `PreToolUse` runs before a call, `PostToolUse` runs after a call, and `PostToolUseFailure` runs after a call fails.
- At the edges of a session, `SessionStart` runs when it starts and `SessionEnd` runs when it ends.
- At the end of a reply, `Stop` runs when Claude finishes responding.

**Local components.** Three included components are labeled as running on the user's computer: Salesforce API Context, Salesforce LSP and Salesforce Metadata Experts.